**From cURL suggestions to the Anthropic SDK for Rust**

In a Rust project, Claude Code used to suggest cURL where it now reaches for the Anthropic SDK for Rust. The switch came on December 17, 2026, when Claude Code 2.1.352 added Rust as a language covered by one of its skills. That skill is `/claude-api`.